**Q: I switched off usage reporting for Claude Desktop. That wiped what Anthropic had, right?**

No. Turning off the **Report desktop usage to this organization** switch stops reporting and hides the counts on the **Desktop usage** page, but the counts and records that Anthropic already stored stay stored. In the Enterprise Admin Console for a Claude Desktop 3P deployment, the switch is under **Organization settings > Desktop 3P > Telemetry & updates**. That is the place to go when you want Claude Desktop to stop sending session and token counts. Removing the stored data is a separate action on the same page: click **Delete** next to **Stored usage data**, and then click **Delete usage data**.